AIG Lexington's Middle Market Property business is described in Anthropic's case study on AIG as a large and fast-growing area of the company. The case study lists three results for that business as of March 31, 2026: quoted submissions rose 30%, time-to-quote fell 55%, and submissions bound rose 40%. Underwriters in this business use Underwriting by AIG Assist, the tool that AIG built in collaboration with Anthropic.